**Q: What if the ip-legal skill simply can't pin down who the infringer is? Some sellers don't appear in any registry.**

The `/ip-legal:cease-desist` skill in Anthropic's claude-for-legal repository has Claude state the gap openly. When critical counterparty diligence items cannot be answered, for example when the entity cannot be confirmed, or its size is unknown and it is on no public register, the skill supplies this flag: "I can't confirm [entity / size / counsel] from available sources. Do you have this, or should we pause until a paralegal or OC runs the confirmation?" OC means outside counsel. You can supply the missing information yourself or pause until the confirmation has been run.